# How to Run the Knowledge Graph Extraction Evaluation in claude-cookbooks

The Knowledge Graph Extraction Evaluation in Anthropic's claude-cookbooks repository measures how well entities and relations are extracted from text. It scores both against a gold set, meaning answers labeled by hand, which is stored in `capabilities/knowledge_graph/data/sample_triples.json`. All commands below are run from the repository root.

**Step 1. Install dependencies.**

```bash
uv sync --all-extras
```

**Step 2. Set the API key.** Copy the example environment file, then edit the new `.env` file to add `ANTHROPIC_API_KEY`.

```bash
cp .env.example .env  # then edit .env to add ANTHROPIC_API_KEY
```

**Step 3. Run the script.**

```bash
uv run python capabilities/knowledge_graph/evaluation/eval_extraction.py
```

**Step 4. Read the metrics.** The evaluation reports three figures for entities and three for relations. Precision (P) is the fraction of extracted items that match the gold set, recall (R) is the fraction of gold items that were extracted, and F1 is a single score that combines them.

**Step 5. Check the model before comparing with the published baseline.** The evaluation's README lists expected ranges for these metrics, but they were recorded with `claude-haiku-4-5` and the extraction prompt from the knowledge graph guide. The script `eval_extraction.py` now defaults to `claude-haiku-5-5`. A default run therefore uses a different model from the one behind the README's table, and the README tells users to re-run the script to refresh those numbers.